A subtitle translation pipeline carries a year of accumulated settings: a chosen thinking depth, a cost-per-episode estimate, a long system prompt and several skills. All were tuned for Claude Fable 5.1, and the developer hopes to reuse them on Claude Fable 5.2 untouched.

The migration is mostly drop-in, but it includes two reviews. The first is re-running the effort sweep, meaning a comparison of effort levels, which control how deeply the model thinks, on the pipeline's own evals. New cost and latency baselines follow, since prices drop from $10 and $50 USD to $8 and $40 USD per million input and output tokens.

The second is checking the system prompts, skills and other instructions designed for earlier models. A line such as "answer directly without deliberating" should go: in Anthropic's testing it didn't stop Claude Fable 5.2 from thinking at `medium` effort and above.